**Choosing a reply mode for a Slack channel in Claude Tag**

The `reply_mode` setting of the Claude Tag API (beta, Claude Enterprise only) decides how Claude takes part in a channel. Its value is an object with a `type`:

```json
{"type": "mention_only"}
```

**Pick `automatic` when Claude should chime in by its own judgment.** Labeled **Respond automatically** in claude.ai, this mode has Claude read the channel and reply when it can help. If the channel is quiet or busy, Claude can stop reading it on its own.

**Pick `always_awake` when that stopping is unacceptable.** **Always awake** behaves like `automatic`, except that Claude doesn't stop reading on its own. It might not be available in a given channel.

**Pick `mention_only` when people should call Claude in.** Under **Only when @-mentioned**, Claude replies to an @-mention from a person. Expect two exceptions. Claude can answer without a mention in a thread that it has already joined. It also replies to a person's unmentioned messages in a code channel, meaning a channel started from another channel, its parent. A team that wants silence until a mention won't get it there.

**Pick `thread` when each new topic deserves its own session.** In claude.ai this is **Start a thread session for every top-level message**. A new top-level message from a workspace member gets a session in a thread beneath it, though some messages don't start one. The mode might not be available to an organization, and a code channel never supports it.

A code channel doesn't take its mode from its parent. A public parent in the same workspace contributes only instructions and the environment.